The creation of a new Team or Enterprise subscription is logged in the activity feed of the Claude Compliance API. It is a different event from a renewal, which has the type `subscription_renewed`, and from a plan upgrade such as Team to Enterprise, which has the type `subscription_upgraded`. In the results of `GET /v1/compliance/activities`, a newly created subscription appears with the type `subscription_started`.